**`input_type="query"` in a Voyage AI retrieval call**

`input_type="query"` tells Voyage AI's `embed()` method, in the `voyageai` Python package, that the text is a search question. Its counterpart, `input_type="document"`, marks the texts being searched.

```python
import voyageai

vo = voyageai.Client()
query = "When is Apple's conference call scheduled?"
query_embd = vo.embed([query], model="voyage-4", input_type="query").embeddings[0]
```

The lone question is wrapped as `[query]`, a list with a single item, and `.embeddings[0]` extracts the one vector that `voyage-4` returns for it. That vector is then compared with vectors made from the corpus using the `"document"` value.